**New to the vidIQ plugin for Claude and getting an error. Where do I begin?**

Begin with vidiq-get-started, the component of the vidIQ plugin intended for setup, connection or capability checks, and account or job problems. It does five things: it connects vidIQ MCP, checks channels and credits, troubleshoots errors, recovers jobs, and chooses a workflow. That makes it relevant both on first setup and later on. An error falls under its troubleshooting role, a job that needs recovering falls under job recovery, and a question about your channels or credits falls under its checks. It can also pick a workflow when you aren't sure which one fits.